`code-quality-reviewer`, the sample agent in the plugin-dev AI-Assisted Agent Generation Template, is instructed to grade each issue as critical, major or minor and to deliver a structured review in six parts: Summary (2-3 sentences), Critical Issues (must fix), Major Issues (should fix), Minor Issues (nice to fix), Positive observations, and Overall assessment. Its system prompt ends with the instruction "Include file names and line numbers for all findings."